**Packages and run command for the Claude Agent SDK Hello World demo?**

Cloned anthropics/claude-agent-sdk-demos, looking at the TypeScript Hello World example. What do I install, and how do I start it?

**Answer:** One npm command pulls in everything the Hello World example needs: the Claude Agent SDK package itself, plus `typescript`, `@types/node`, `tsx` and `zod`.

```bash
npm install @anthropic-ai/claude-agent-sdk typescript @types/node tsx zod
```

Then launch the script through `tsx`:

```bash
npx tsx hello-world.ts
```

Before that first run, export your `ANTHROPIC_API_KEY` and create the folders with `mkdir -p agent/custom_scripts`, because the example uses `agent` as its working directory.